**Objects are migrated, but the cluster's record isn't**

Re-storing all Agent Sandbox objects as `v1beta1` doesn't complete the self-hosted Claude Managed Agents migration, since newer GKE versions will turn away new sandboxes unless the resource definitions are updated too. The update is cluster-level, so it isn't repeated per environment. Apply it only when no object remains unmigrated, as a missed one can't be read or deleted once `v1alpha1` is removed. The field to set is `storedVersions`:

```bash
kubectl patch crd sandboxes.agents.x-k8s.io --subresource=status \
  --type=merge -p '{"status":{"storedVersions":["v1beta1"]}}'
```

Issue the same patch for `sandboxclaims.extensions.agents.x-k8s.io`, `sandboxtemplates.extensions.agents.x-k8s.io` and `sandboxwarmpools.extensions.agents.x-k8s.io`.